A `text` block placed after the last `tool_result` in the same `user` message is how to pass a user's words to Claude Sonnet 5.5 or Claude Haiku 5.5 during a tool round. A system message is the wrong carrier there. Both models are trained to resist prompt injection through tool results, so they can treat a system message that directly follows a tool result as untrusted text and ignore it.

```text
user message:
  tool_result
  tool_result   (the last one)
  text          (the user's words)
```